**List Message Batches on Google Cloud (Anthropic managed)**

List Message Batches, from the Claude API's beta reference, is served on Google Cloud (Anthropic managed) at `claude.googleapis.com`. The URL contains the Google Cloud project, the `global` location and the workspace ID, then `/invoke/v1/messages/batches`. Authorization is a bearer token printed by `gcloud auth application-default print-access-token`.

```bash
curl https://claude.googleapis.com/v1/projects/$ANTHROPIC_GOOGLE_CLOUD_PROJECT/locations/global/workspaces/$ANTHROPIC_GOOGLE_CLOUD_WORKSPACE_ID/invoke/v1/messages/batches \
    -H 'anthropic-version: 2026-10-21' \
    -H "Authorization: Bearer $(gcloud auth application-default print-access-token)"
```